Requests that trigger a Claude Code routine are restricted in a `limited` cloud sandbox in Claude Managed Agents (beta). The routine's token counts as the key, so a token from an organization other than the session's gets 403. The error applies even if you trust that organization, and it reaches sandboxes in stages from December 14, 2026.